**Q: After moving to anthropic-sdk-go 2.22.0, my beta plugins code can't find the Beta-prefixed error types it used. Were they deleted?**

They were renamed and moved. Version 2.22.0 of the Anthropic Go SDK (2026-12-14) added plugins and plugin marketplaces outside beta. For beta callers, the error and details types for these six codes lost their Beta prefix and moved out of the beta namespace:

- `plugin_name_taken`
- `registration_pending`
- `scan_failed`
- `scan_pending`
- `skill_name_taken`
- `unsupported_charset`

Point your references at the unprefixed types outside the beta namespace. One thing was actually removed in that release: a plugin installation setting's target lost its `organization_member` variant, so code that handles or builds that variant has to change.